**Who the EFS offering requirements are about**

When a company builds on Claude and offers Enterprise Frontier Safeguards (EFS) onward to the customers it serves, a set of requirements governs how it does so. The majority of them vary with the type of offering, promptable or non-promptable, so the company needs to know which type each offering is. Throughout these requirements, the company's own customers to whom EFS is offered go by the name end customers.